`anthropic-efs-ingest` is an example of a role name without the 20-character digest that the current Terraform file for Claude's Enterprise Frontier Safeguards (EFS) puts in its IAM role names. If the role names in your Terraform outputs look like that, applying the current file in that directory would delete those roles, and Anthropic would lose access to the Amazon S3 bucket. The file must never be applied where an older one was applied. Leave the existing roles untouched and contact Anthropic.